No agent text appears and no paused tool call gets confirmed if a Go program relies on automatic custom tool execution alone in a Claude Managed Agents session. Confirmations, the allow or deny answers to calls that are waiting for a decision, and the display of messages both come from the application's own event loop. That division is why the SDK's session tool runner, made with `client.Beta.Sessions.Events.NewToolRunner`, always operates alongside a hand-written loop that reads the session's event stream.